**From problem to product: stages in Postman's adoption of Claude**

Anthropic's case study traces how Postman, the API platform, came to build on Claude. The story falls into five parts.

**The problem.** API work was split into separate manual tasks. For each endpoint, a developer typically wrote tests, generated documentation, updated the OpenAPI spec and synced everything with Git. Across thousands of enterprise endpoints the result was drift, meaning outdated documentation, mismatched tests and inconsistently applied standards.

**The goal.** With AI agents becoming primary consumers of APIs alongside human developers, Postman wanted an AI-native experience that knew a developer's full workflow and could act across the entire platform. It did not want AI bolted onto individual tasks.

**The evaluation.** Several model providers were measured on output quality for development and coding tasks. Postman found Claude's results consistently the best, with code generation a particular strength, and it picked Claude Opus 4.6 as the default for its Agent Mode assistant. Single-shot performance also stood out to the team, as developers favored complete, usable outputs over repeated requests for confirmation.

**The integration.** Amazon Bedrock was the route to production, and no infrastructure had to be rebuilt. CEO Abhinav Asthana said that Postman already used Opus 4.6 and that Sonnet shares much of its capability profile, so adding Sonnet was quick: "Once we made the call, getting up and running was a matter of hours, not weeks."

**The extension.** Beyond Agent Mode, Postman released a Claude Code plugin, a Claude connector and a Claude skill. These let developers in Claude Code or Claude.ai run collections to test APIs, generate idiomatic client code, and sync Postman workspaces with their codebase.